Looking for a Jotform form by its name, topic or date is one request, and asking to see or try a particular form is another. The Form Creator plugin in the Claude marketplace assigns the search to list-forms and the viewing of a specific existing form to display-form. Finding forms, listing them and sharing a form's link all fall outside what display-form is intended to do.